`builtinToolPolicy`, the key that sets approval for built-in tools in Claude Desktop on third-party (3P) deployments, treats rule entries and tool names differently. For a rule such as `Bash(curl *)`, Claude Code managed settings usually win unless `parentSettingsBehavior: merge` is set. A plain tool name like `Bash` still applies. Update all devices before relying on rules, because older versions drop them and the tool then runs without a prompt.